In the agent identity settings of a self-hosted Claude Managed Agents server, `agent_identity.token_lifetime` is the gap between an agent token's `iat` claim and its `exp` claim. It defaults to `5m` and can't exceed `15m`. Its lower bound depends on a second setting: it equals `limits.mcp_call_timeout` plus `1m`, so a longer MCP call timeout raises the smallest allowed lifetime. Any token that the server has already sent remains valid until its own `exp`.